To personalize Anthropic's Operations plugin (GitHub repository anthropics/knowledge-work-plugins), a user can record six details under the keys `company`, `team`, `reportingCadence`, `approvalChain`, `complianceFrameworks` and `fiscalYearStart`. In the README's template, for instance, `reportingCadence` is `"weekly"` and `fiscalYearStart` is `"January"`. A user who has not configured these details is asked for them interactively by the plugin. The local settings file that stores them is created at `operations/.claude/settings.local.json`.